**Pre-submission checklist for a Message Batch in the Claude Ruby SDK**

A Message Batch is a group of Claude API message requests submitted in one call, with the replies collected later. Go through these five checks before calling `create` from Ruby. In the code, `client` is an existing SDK client.

```ruby
batch = client.messages.batches.create(
  requests: [{
    custom_id: "review-481",
    params: {
      model: :"claude-opus-5-6",
      max_tokens: 16000,
      messages: [{ role: "user", content: "Summarize this product review: ..." }]
    }
  }]
)
puts "Created #{batch.id}"
```

1. **Does every request have a `custom_id`?** This label comes back on the matching result as `entry.custom_id`. Results are not delivered in submission order, so the label is how a reply is paired with its request.

2. **Are the message settings inside `params`?** `model`, `max_tokens` and `messages` belong in that hash, one level below `custom_id`. Above, the model is the Symbol `:"claude-opus-5-6"`, quoted after the colon.

3. **Is `params` free of `BaseTool` and `BaseModel` classes?** Batch parameters accept neither. Write those parts as hashes. When a class already describes the structure you need, call `.to_json_schema` on it to obtain the schema.

4. **Does the job use a beta feature?** If it does, switch the namespace to `client.beta.messages.batches` and give `betas:` as its own argument next to `requests:`.

5. **Is there somewhere to keep `batch.id`?** Processing may last as long as 24 hours. You will need the ID afterwards, because `retrieve`, `results_streaming` and `cancel` all take it as their argument.